A training company shows its course videos inside Claude, and instructor Ben records screencasts with tiny terminal text. His instructions tell learners to click the player's expand button in the corner, which he assumes will work as it does on the company website.

Developers of MCP Apps should plan for `Element.requestFullscreen()` to fail. This holds in views, the rendered instances of an app's UI in Claude, and in embedded sites, the websites a view loads in an `<iframe>`. Moving the player from the embedded site into the view's own page therefore doesn't avoid the problem.

A video player's full-screen button is something the course shouldn't depend on. Ben's developer designs the lesson so the video is readable without it, and Ben removes the step that tells learners to press that button.